Two `tool_info` labels help an Inference hooks AI security server (Claude Enterprise only) tell tools apart, each with a caution. The server or group a tool belongs to, like `"crm"` for the MCP tool `crm_search`, comes in `toolset_name` on some tools, but it isn't a stable identifier. The versioned type of an Anthropic-defined tool, like `web_search_20250305`, must be matched exactly and never parsed for its name or date. That value comes in `tool_type`, present on all platform tools (those the Claude API runs) and on some client tools.